Prompt caching, which caches frequently used context between API calls, was announced by Anthropic with two headline figures for long prompts: costs reduced by up to 90% and latency reduced by up to 85%. Both numbers are upper bounds. Anthropic said customers could get these reductions while also giving Claude more background knowledge and more example outputs.